**How do we know whether adding Claude Code to CI/CD is paying off? Do we need to build new dashboards?**

The AI-native SDLC playbook names two measures, and both draw on systems you already run.

The leading indicator is the share of pipeline failures that get triaged without paging a human. You take that figure from the CI/CD pipeline logs.

For the lagging indicator, use the DORA measures, short for DevOps Research and Assessment. Your CI system and deployment tooling already emit these, so the data for tracking them comes from existing tools.